**`claude-fable-5-1` and `claude-mythos-5-1`: four valid advisors**

`claude-fable-5-1` and `claude-mythos-5-1` accept just four advisors when they serve as executor with the Claude API's beta advisor tool. The executor is the request's top-level `model`; the advisor is the model in the tool definition that it consults for planning. The permitted values are `claude-mythos-5-2`, `claude-fable-5-2`, `claude-mythos-5-1` and `claude-fable-5-1`, and an invalid pairing returns `400 invalid_request_error`. A definition that suits either executor:

```json
{
  "type": "advisor_20260301",
  "name": "advisor",
  "model": "claude-fable-5-2"
}
```